Effort is the only request parameter that controls how much Claude Sonnet 5.6 thinks. It is set inside `output_config` on a Messages API request. This Python SDK call picks the `medium` level:

```python
client.messages.create(
    model="claude-sonnet-5-6",
    max_tokens=4096,
    messages=[{"role": "user", "content": "..."}],
    output_config={"effort": "medium"},
)
```

Because Claude Sonnet 5.6 allows neither disabling thinking nor a thinking budget, the `thinking` field can't adjust the amount.